**Should my monitor ignore channel setup events when the Claude Tag API call that caused them failed?**

Not if the failure was a channel setup error. In that case the request had already set the Slack channel up before returning the error, so the events describe something that really happened. Any request that sets up a channel records a pair in the Activity Feed: `ccr_agent_created` for the setup, and `ccr_agent_slack_binding_created`, which ties the channel to its Slack IDs. Expect both after a clean success and both after a channel setup error. The Claude Tag API is in beta and available to Claude Enterprise organizations only.